A wine-pairing assistant for a grocery chain runs on the Claude API, and its product lead can't tell how much of a proposed speedup comes from engineering and how much from spending more.

A measured latency search on the project's eval separates the two by choosing a winner twice. Both picks come from eligible configurations: model, effort and thinking settings, with their switched-on changes, that clear the quality bar, hold any limit on a second wait and sit within the cost limit per task.

The first pick is the fastest on the chosen wait among those costing no more per task than the baseline, the current setup. It shows what the changes give with no money added. The second pick is the fastest of all eligible configurations. The gap between the two results is what the extra dollars buy.